Automated background work by Anthropic systems, done with no user or customer credential, appears in the Claude Compliance API Activity Feed as `system_actor`; read `service` for the process name, and expect null if it is unknown. When Anthropic acts on your organization through something like internal tooling, the record uses `anthropic_actor` instead. No individual operator's email is available there: the `email_address` field is included to match the shape of `user_actor` and never holds anything but `null`.